**`max_resumes=3` in the Anthropic Python SDK**

`max_resumes=3` limits `BetaAutoResumeMiddleware` to three resuming requests per turn for Resumable Messages (beta, Claude API). The streaming call itself passes neither `resumption` nor `betas`.

```python
from anthropic import Anthropic, BetaAutoResumeMiddleware

client = Anthropic(middleware=[BetaAutoResumeMiddleware(max_resumes=3)])

with client.beta.messages.stream(
    model="claude-opus-5-6",
    max_tokens=32768,
    messages=[{"role": "user", "content": "Write a 20,000-word guide to SQL indexes."}],
) as stream:
    response = stream.get_final_message()

print(response.stop_details)
```

A turn that reaches the limit, or that gets no resumption token, can leave `response` unfinished. Check the last response before treating it as complete.